An interview-practice coach needs the candidate's last two answers word for word in order to give feedback, yet a condensed history paraphrases them. The developer wants a moment to put those answers back before Claude replies.

Threshold compaction in the Claude Messages API (beta, header `compact-2026-01-12`) offers that moment. Normally the API writes its summary of older context and carries straight on with the response, because `pause_after_compaction` defaults to `false`. Set it to `true` and the API stops once the summary is generated:

```json
{"type": "compact_20260112", "pause_after_compaction": true}
```

During the pause, the coach appends the returned `compaction` block to its messages, adds further content blocks such as the preserved recent answers or an instruction-oriented message about feedback style, and sends a new request. The API also pauses when it writes no summary, and in that case the original messages have to be kept.